An unfamiliar term stops a developer who is budgeting a move of his astronomy-club newsletter tool away from Amazon Bedrock: "Claude Consumption Unit." His old spreadsheet has no column for it, and he is tempted to reuse the previous numbers.

The term belongs to his destination, Claude Platform on AWS, where Anthropic operates Claude and access runs through an AWS account. Claude Consumption Unit rates are part of that platform's pricing, and Anthropic's pricing page lists them under Claude Platform on AWS pricing. His estimate should be built from those rates.

Charges are billed through AWS Marketplace. AWS remains the invoicing party, but the billing channel changes from a native AWS service to the Marketplace. Negotiated discounts and AWS Marketplace private offers do not transfer automatically between Bedrock and Claude Platform on AWS, so any such terms need to be set up with an Anthropic account representative.